**Q: I'm new to all these acronyms, so bear with me. Is there some ISO standard for keeping information secure, and does Anthropic have it? We're trying out the Anthropic API.**

The one you are thinking of is ISO 27001, which deals with Information Security Management. Anthropic maintains ISO 27001:2022 as a compliance credential for its commercial products, a group that includes the Anthropic API and Claude for Work.

It is easy to mix up with Anthropic's other ISO credential, ISO/IEC 42001:2023, whose subject is AI Management Systems. For information security, the number to remember is 27001:2022. Anthropic treats consumer plans such as Claude Free, Pro and Max separately from this commercial list.